Expected answers and grader reasoning accompany each grade shown on a custom hillclimb results page, the HTML page added to `report.html` when a Claude app is improved in rounds against an eval. Two exceptions apply. Expected answers are omitted if the app under test can read the flow directory, which is where the page is stored. Judge explanations for cases in the test split, the held-out set, are never embedded and appear only as links to their files.